**Q: What do I type to get Claude to make a meeting widget? Exact wording, please.**

Anthropic gave this prompt in its December 14, 2026 announcement of Claude's Home Screen widgets:

"Make me a Home Screen widget with my next meeting, what I need to know for it, and a button to join."

The request is ordinary language that names the three things to display: the next meeting, the preparation details, and a join button. In Anthropic's example, the resulting widget showed a Budget review meeting, a Join button, two notes, and the location. Anthropic noted that you can start from the same prompt but your widget may look different, and you can ask Claude to change it.